Anthropic's verification programs are the gate to Claude Mythos 5.2: the model is available only to organizations verified through one of them. The Cyber Verification Program is an example of such a program. An organization that wants access has two ways to request it. It can apply to the program that covers its use case, or it can contact its account team.